**I've been storing the `webhook-timestamp` header as the time a Claude Managed Agents event happened, but it differs between retries of the same event. Which time should I trust?**

Store the payload's `created_at` field for when the event occurred. It is named `createdAt` in the Java and PHP SDKs and `CreatedAt` in C# and Go.

The `webhook-timestamp` header is the clock for a delivery attempt. Claude Managed Agents webhooks (beta) stamp it when the attempt is signed and generate a new value on every retry, which explains the difference you see. The SDK's signature helper runs a freshness check that rejects payloads more than 5 minutes old, and regenerating the header keeps retries from being rejected by that check.